**Timeline: How Anthropic's Legal Team Came to Automate Routine Review with Claude**

**The starting point.** Before Claude, in-house legal work at Anthropic followed a set pattern. A request arrived by Slack or email, the lawyer opened the Google document, read it, inserted comments and went back to the client, and two or three more exchanges followed.

**The whiteboard session.** The legal team gathered in a conference room and wrote out its pain points. The list included marketing review turnaround that stretched for days, contract redlining that consumed hours of manual comparison, privacy impact assessments whose formats had to be recreated from scratch, and physical mail triage. Mark Pike, Associate General Counsel, said the goal was to turn the legal team from "the department of no" into cross-functional thought partners. In his view, a legal team that gets excited about AI stops blocking wider adoption, and other teams realize they can do the same.

**Several months of experimentation.** Some of the biggest pain points became four repeatable workflows: marketing review, contract redlining, outside business activity review (a conflict-of-interest check) and privacy impact assessments.

**A measured result.** Once the marketing self-review tool was in the legal queues, turnaround fell from two to three days to 24 hours. Content submitted for formal review is triaged to the right lawyer with issues already flagged. Pike noted that he still reads the blog post and reviews the work himself.

**December 8, 2025.** Anthropic published "How Anthropic's legal team cut review times from days to hours with Claude." In it Pike, a product lawyer, described building these workflows with no coding required, to automate repetitive tasks such as reviewing marketing content and redlining contracts.